Dario runs a small solar-panel installation firm, and his day is split between calls, chat messages and the software where his team tracks prospective customers. He would like to handle that software by talking to an assistant. His team uses Supersei, a sales CRM, which is a system for managing prospective customers (called leads) and the contact with them. The Claude marketplace on claude.com lists a connector named Supersei CRM that lets users run their Supersei sales CRM from a conversation with Claude. It covers leads, calls, WhatsApp, meetings, campaigns, reports and workspace setup, with exactly the user's permissions. Dario opens the Supersei CRM page in the marketplace, chooses "Add to Claude", and then asks for what he needs in plain language.